**Am I right that one of Vega's bank customers was facing a multimillion-dollar bill just to see some of its own logs?**

Yes. According to the Claude case study on Vega, a top-four global bank had no visibility into three kinds of telemetry: Amazon VPC Flow Logs, AWS CloudTrail and Microsoft 365. Ingesting that data into a legacy SIEM (security information and event management platform) would have cost an additional $6 million, so it stayed out of reach. With Vega's Claude-powered cyber defense platform, which works on security data where it lives without ingesting it, the bank gained the telemetry that it previously couldn't afford.